When a member's effective spend limit is their own per-user limit, the Claude API shows it by setting the row's `source` field to type `user`. In the sample List Effective Spend Limits response, `source` is `{"type": "user", "user_id": "user_01WxYzAbCdEfGhJkMnPqRsTu"}`, and `scope` contains exactly that object too. The endpoint is `GET /v1/organizations/spend_limits/effective`; it serves Claude Enterprise organizations and does not support Claude Console organizations.